**Where the accepted design for MCP elicitation enums is recorded**

A developer who wants to see how the Model Context Protocol (MCP) came to revise its enum schemas for elicitation can read the Standards Track proposal that chughtapan created on 2025-08-11. That document is SEP-1330, "Elicitation Enum Schema Improvements and Standards Compliance", and its status is Final. It shows what was accepted at the time and is not updated when the protocol changes later. What MCP requires today is settled by the current specification together with its changelog, which take precedence over the SEP text.